**Our worker crashed and lost its set of run IDs. Which SDK call returns a session's workflow runs?** *We use dynamic workflows in Claude Managed Agents, and I assumed runs had their own list endpoint.*

No endpoint lists runs. In the Managed Agents beta (`managed-agents-2026-04-01`), you rebuild that set from the session's event history. A workflow run is a job that the agent starts for work with many pieces, and two events bracket it: `workflow_run.created` and `workflow_run.status_ended`.

After reconnecting, list the session's events with `types[]` set to those two types. Add the `workflow_run_id` of each `workflow_run.created` to your set, and remove the ID of each `workflow_run.status_ended`. The IDs left over are the open runs.